**Q: I'm new to Claude and a colleague who just left had shared a project with us. Where would I look for it now that she's been removed?**

That depends on how she shared it. If she shared the project with your entire Claude Team or Enterprise organization, look under the "Team" tab, where remaining members can view or edit it according to their permissions. If she shared it with specific people only and you were among them, it appears under your "Shared with me" tab.

A project she left private isn't accessible to other members after her removal. In the new version of projects (beta), projects stay with the removed user's account and other members can't open them.